**How often to check on an MCP task**

A client that asks about an asynchronous task too often can be rate-limited, because servers MAY throttle polling that is faster than the interval recorded for the task. That interval is not fixed and MAY change while the task lives. The client checks for completion with `tasks/get` requests and SHOULD pace them by the value supplied in responses, which is the `pollIntervalMs` field. These rules are in the Model Context Protocol (MCP) Tasks Extension proposal SEP-2663 (created 2026-04-27, Final), which omits protocol changes made after finalization.